A direct connection to Anthropic is required for Claude Code (local mode) to be covered under a Claude Enterprise organization's Business Associate Agreement (BAA). Sessions that pass through a cloud provider fail that condition, even when the organization has applied the HIPAA configuration. Members can still run Claude Code through Microsoft Foundry, Amazon Bedrock, or Google Cloud's Agent Platform, but such sessions do not get the configuration, and protected health information (PHI) must stay out of them.